A product manager has linked Claude to an outside service her team uses daily. Claude can reach the data, yet she keeps typing long explanations of how to carry out routine tasks there, and she wonders whether the vendor has already written such guidance.

She should look for a partner skill. In the Claude apps, partner skills come from Anthropic's partners and are built to work with those partners' MCP connectors. The connector lets Claude reach the external service and its data, and the skill supplies a task-specific procedure that Claude loads when a request matches.

To look for a skill that isn't in her list, she browses the directory at claude.ai/customize/skills and selects **Add** on the one she wants. Skills installed from the directory are view-only. She should install only from trusted sources, since prompt injection and data exfiltration are the main risks of skills.